Faster development workflows and automated UI interactions are the jobs of two Anthropic tools: Claude Code handles the first, and Computer Use handles the second. A learner can see both at work, along with Model Context Protocol (MCP) integration patterns, in 7 lessons at Claude Academy. Those lessons are the "Agents" module of the course "Claude with Amazon Bedrock".